`members` is an optional array on the `parent_organization_centralized_management_enrolled` activity, which the Claude Compliance API returns from `GET /v1/compliance/activities` when a parent organization is enrolled in centralized management. The array lists the members granted parent-organization roles at enrollment. Each object in it has two fields: `role`, the parent-organization role held, which is `"admin"`, `"owner"` or `"unspecified"`, and `user_id`, a string with the tagged ID of the member's account.